**How to check your own code before open-sourcing it with `/oss-review`**

The ip-legal plugin in Anthropic's claude-for-legal repository includes `/oss-review`, a license compliance skill. When a team is preparing to release its own code, the skill runs an outbound check. The "outbound license" is the license the team has chosen to release under.

1. **Test the outbound license against every embedded dependency.** Each embedded license must be compatible with it. The skill's example is that you cannot release under MIT if you have embedded GPL code, because the combined work must be GPL.
2. **Look at how the embedded licenses combine.** The skill calls GPL-2.0 only plus Apache-2.0 historically a known incompatibility, and says MPL, EPL and GPL combinations need careful checking.
3. **Confirm the LICENSE file** is present and correct.
4. **Confirm the NOTICE file** is present and lists the required attributions, for Apache-2.0 and others.
5. **Confirm third-party license texts** are bundled where required.
6. **Go through the repo history.** It should hold no proprietary or confidential code, no customer data and no embedded credentials.
7. **Check the project name** against trademark and brand policy, which is separate from the copyright license.
8. **Handle the resulting memo with care.** The memo and any dependency list reviewed may be privileged, confidential, or both, and the output inherits that status. Distribute it only within the privilege circle. The memo opens with a work-product header taken from the plugin's practice profile; strip that header before any external delivery, including before attaching the memo to an engineering ticket outside the privilege circle.